`prefix_mismatch_behavior: "error"`, set under `thinking.block_binding` with the Claude API beta header `thinking-binding-controls-2026-08-01`, makes a thinking block that no longer matches its conversation return a 400 on models with preserved thinking, such as Claude Fable 5.2:

```text
messages.7.content.0: Invalid `signature` in `thinking` block. The block is bound to a different conversation. Remove the block, or set `thinking.block_binding.prefix_mismatch_behavior` to "drop_block". Content that preceded this block when it was created is missing from this request, starting at `messages.2`.
```

The last sentence names the first changed path. Its wording varies with the kind of edit, and it is sometimes absent.